Rescaling returned coordinates is the Claude API's fallback technique for lining up Claude's boxes and points with your image. Claude reports pixel positions in the image after resizing it to the model's limits, and rescaling converts those positions to normalized values or to positions on the original. Use it when pre-resizing, the more reliable method of sizing the image yourself before upload, is impossible, as with images from an upstream system you can't modify. The calculation depends on the uploaded image's pixel dimensions, which rules out PDF uploads.